**The Blockworks plugin for Claude: an overview**

Blockworks is a plugin listed in the Claude plugin marketplace that supplies crypto research and market data from Blockworks. Its listing describes four kinds of access. A user can search research, news and governance documents. A user can query datasets on assets, protocols and markets. The plugin also lets a user read Blockworks' monitoring coverage of industry developments, and it lets a user read their own watchlists.

The package contains four components, each of a different type:

1. **Blockworks**, the connector, which connects to `mcp.blockworks.com`.
2. **crypto-research**, a skill.
3. **/research**, a command.
4. **crypto-analyst**, an agent.

The first component shares its name with the plugin as a whole, so the two are easy to confuse. "Blockworks" as a plugin refers to the full bundle of four parts, while "Blockworks" as a component refers only to the connector whose address is `mcp.blockworks.com`.

Among the four parts, the `/research` command is the one described as producing a particular document. It takes a crypto asset, a protocol or a topic as its subject, researches that subject using Blockworks data, and writes a cited brief, meaning a short written report that includes citations. The subject does not have to be a single named asset: the description lists a topic alongside assets and protocols as something the command can research.